**`criteria_evaluation` and `policy` in `waypoints/assessment.json`**

Within the `waypoints/assessment.json` file produced by the Prior Authorization Review skill in anthropics/healthcare, `criteria_evaluation` is a list with one entry per coverage criterion. Each entry holds the criterion, a status of MET, NOT_MET or INSUFFICIENT, evidence, notes and a confidence from 0 to 100. The `policy` object describes the coverage policy by ID, title, type (LCD/NCD, the Medicare policy types), contractor and covered indications.

```json
"policy": {
  "policy_id": "...",
  "policy_title": "...",
  "policy_type": "LCD/NCD",
  "contractor": "...",
  "covered_indications": ["...", "..."]
},

"criteria_evaluation": [
  {"criterion": "...", "status": "MET/NOT_MET/INSUFFICIENT", "evidence": [...], "notes": "...", "confidence": 0-100}
],
```